**`error.details.error_code` on Revoke API Key**

`error.details.error_code` is the location in the response body that holds the specific error code from the Claude API's Revoke API Key endpoint, `POST /v1/organizations/api_keys/{api_key_id}/revoke`. The endpoint's own codes are `api_key_requester_unconfirmed` and `sandbox_egress_restricted`, both sent with HTTP status 403. To read one, follow the body from `error` to `details` to `error_code`.